**Minimal Go request to Claude Opus 5.6 with a JSON schema for the output? Copy-paste preferred.**

This uses structured outputs in the Claude Go SDK, with the schema written as a raw map:

```go
client := anthropic.NewClient()

message, _ := client.Messages.New(context.TODO(), anthropic.MessageNewParams{
	Model:     anthropic.ModelClaudeOpus5_6,
	MaxTokens: 1024,
	Messages: []anthropic.MessageParam{
		anthropic.NewUserMessage(anthropic.NewTextBlock("Which city? Ship it to Lisbon.")),
	},
	OutputConfig: anthropic.OutputConfigParam{
		Format: anthropic.JSONOutputFormatParam{
			Schema: map[string]any{
				"type": "object",
				"properties": map[string]any{
					"city": map[string]string{"type": "string"},
				},
				"required":             []string{"city"},
				"additionalProperties": false,
			},
		},
	},
})
```

`anthropic.NewClient()` creates the client, and `client.Messages.New` takes a context plus `anthropic.MessageNewParams`. The model constant is `anthropic.ModelClaudeOpus5_6`. The prompt is a text block wrapped by `anthropic.NewUserMessage`, and the schema sits two levels down, under `OutputConfig` and then `Format`. Read the JSON from the text block in `message.Content`.